**I used to compact my Claude Code conversation in VS Code with one click on the context indicator. Now clicking it doesn't compact anything. Is it broken?**

Probably not. The number of clicks depends on the **New Look** setting (`claudeCode.newLook`) of the Claude Code VS Code extension, which changes the design of the chat panel and the sessions list.

With New Look on, compacting is a two-step action: click the context indicator, then click **Compact**. With New Look off, a click on the indicator alone compacts the conversation, which is the behavior you remember. If you're unsure which design your window has, type `/` in the prompt box. Seeing **Turn off new look** there tells you that the window is on New Look, so you need the second click.